One person maintains a birdwatching assistant that shows Claude's answers as they arrive, pulls sightings into typed records and runs long tool loops whose history gets shortened along the way. Ahead of the move from the 0.x `anthropic` Python SDK to 1.x, they want to know which call styles deserve a second look.

Three patterns apply to this app:

1. `.parse(` calls that pass `stream=`, meaning `messages.parse(stream=...)`.
2. `compaction_control`, which is client-side tool-runner compaction.
3. `isinstance(` checks against `Stream` or `AsyncStream` that are aimed at message streams.

```bash
rg -n -F -e '.parse(' -e 'compaction_control' -e 'isinstance('
```

The first and third searches are broad, so the hits need sorting. Only `.parse(` calls on the SDK that include `stream=` are relevant, and names such as `urllib.parse` or a pydantic `.parse_obj` are unrelated and stay unchanged.